An IT coordinator at a casting foundry has checked every option for connecting the production system and found no programmatic way in. She wonders whether the plant is out of options. In the seven-tier access ladder of Anthropic's Claude for Manufacturing plugin, the last rung is Tier 7, the scheduled export contract, in which the customer's IT drops files on a schedule. The ladder calls it "the floor that always works, and the one the rest of the plugin already assumes." The reasoning is practical: a plant that can't provide an API can almost always provide a nightly CSV, because it is already producing one for somebody's Excel report. The ladder lists this tier's build cost as low, with the customer's IT maintaining it, so the coordinator's first question is which reports the foundry already exports.